For a Resumable Messages turn, `output_tokens` records each piece of output a single time, no matter how many requests the turn takes. Resumable Messages is the beta Claude API feature for continuing a paused turn. One situation still produces two output charges for what reads as the same passage: a model's text is refused, and another model starts that text again. Each model generated output in that case, and the developer pays for the output of both.